**Q: My manager's argument: "It's the same Messages API, and our history-trimming code has run clean on Claude Haiku 4.5 for months, so Claude Sonnet 5.6 will be fine." Is that sound?**

No. Those clean months tell you nothing here, because Claude Haiku 4.5 doesn't run the check that Claude Sonnet 5.6 applies. When a thinking block is sent back, Sonnet 5.6 verifies that the system prompt, tools and earlier messages haven't changed, and by default it returns a 400 error if they have.

Claude Sonnet 5, Sonnet 4.6, Sonnet 4.5 and Sonnet 4 don't run this prefix check either. Claude Sonnet 5.5 and Claude Haiku 5.5 might accept a request that Sonnet 5.6 rejects. From any of these models, make your conversations append-only before you switch.